Reading every case inline is not workable once a Claude API eval contains hundreds of them, even though its grader and harness code can still be reviewed in full. The work is divided instead. A script covers all the cases, a stratified sample receives careful reading, and a language model can review cases one at a time. These are Tiers 1, 2 and 3, in that order, of the three-tier audit for eval case sets at scale.